**Which header produced the token decides the way out**

A supply-chain planner on claude-opus-5-6 sets `output_config.task_budget` on its long agent runs. After a refusal, the chosen fallback model won't accept that value, yet `output_config` is supposed to match the refused request. The developer seems stuck between two errors.

With fallback credit (beta), the answer depends on which beta the refused request carried when it returned `stop_details.fallback_credit_token`.

If it was `server-side-fallback-2026-07-01`, the retry may omit `thinking`, `output_config.effort` or `output_config.task_budget` when the fallback model rejects the value. Here the planner deletes `task_budget` entirely. Replacing it with a different value isn't permitted.

If the token came from any other beta, only effort and speed have a way around a rejection. A rejected `task_budget` or `thinking` setting leaves nothing valid to redeem, and the planner should resend the request without the token.